A data engineer at an energy company has a promising prototype agent and must take it to production. She needs finer control over what it remembers, and she is tempted to write the whole run loop from scratch.

The Outtake team advises against that. Its best practice, from building the Recon Agent cyber investigator on Claude, is to match the harness (the memory, tools, skills and guardrails around an agent) to the workload. Validate assumptions fast in Claude Code, then graduate to the Claude Agent SDK when lower-level control over memory, context and sessions is needed. "Don't rebuild the agent loop yourself," the team's list says in Anthropic's July 22, 2026 article.

Outtake followed this path. It prototyped in Claude Code, then carried skills and patterns over to the Agent SDK, keeping its velocity while gaining tighter control over the Recon Agent's memory, context and file system.